A dossier on computationally designed miniprotein binders needs set wording for what its numbers do not prove. In Anthropic's life-sciences GitHub repository, the binder-gauntlet skill handles this by giving Claude prepared caveats on three topics, namely binding evidence, developability and scope, with the instruction to use them verbatim or close to it. The skill designs and checks de novo miniprotein binders, and the caveats for its dossier are kept in the file `binder-gauntlet/references/honest-limits.md`.